A TypeScript developer who wants to call the Claude API through Microsoft Azure AI Foundry has a dedicated library for the job. It supplies a client that authenticates with an API key or with Azure AD (Microsoft Entra) and sends requests to Claude via Foundry. That library is the Anthropic SDK for Microsoft Foundry, and npm publishes it as `@anthropic-ai/foundry-sdk`.